IAM Identity Center is AWS's service for signing in, and it's where you sign in as a role to call Claude in Amazon Bedrock. A role is a set of permissions in an AWS account. Ask your AWS admin for four details beforehand: the AWS account to use, the name of the role, the start URL (the web address where you sign in), and the AWS Region that hosts IAM Identity Center. A Region is one of the places where AWS runs its services.